**Is Greenhouse MCP still in beta?**

Yes. The Greenhouse plugin's listing in the Claude marketplace on claude.com states: "Greenhouse MCP is in open beta." That status sits in the same description as the plugin's recruiter workflows, which include the daily brief, the week's interviews and candidate status. MCP access matters to the plugin in practice, since its configure skill shows which of the plugin's skills your MCP access unlocks and which scopes a Site Admin must add.